**Claude Code says "Incompatible auth server: does not support dynamic client registration". What is it telling me?**

The message means this MCP server can't be set up for OAuth automatically. Dynamic Client Registration is the mechanism that lets Claude Code register as an OAuth client without manual work, and some servers don't offer it. Such a server requires pre-configured OAuth credentials. Register an OAuth app through the server's developer portal, note its client ID and client secret, and supply them when you add the server with `claude mcp add`, using `--client-id` and `--client-secret`. If the server is already in your configuration, run `claude mcp remove <name>` before adding it again. These flags work for HTTP and SSE transports only.